**Q: Changed effort from my browser over Remote Control. The Claude Code session ignored it. Why?**

Check two things on the machine that runs the session.

First, see whether `CLAUDE_CODE_EFFORT_LEVEL` is set. If you pinned an effort level with it, the session keeps that level regardless of what you choose on a connected device.

Second, check the version. Picking a level from the device's effort control requires Claude Code v2.1.234 or later on your machine.

Apart from those cases, Remote Control, which links a local Claude Code session to claude.ai/code and the Claude app, passes the change through. Whether you send `/effort` or use the effort control on the device, Claude Code applies the level to the session on your machine.